**tres-tx-story: tone of the explanation**

The tres-tx-story skill of the TRES Finance plugin for Claude Code sets the audience for its written transaction explanation as someone who understands crypto but not accounting. It instructs Claude to avoid jargon such as "balanceFactor", "sub-transaction" and "FIFO", and to use everyday wording like "sent", "received", "paid as gas" and "swapped X for Y". The skill's own example closes with: "Net result: you traded stablecoins for ETH at roughly $2,476 per ETH."